Sofia deployed her design team's MCP server at `https://tools.example.com/Brand/mcp` and added it to Claude by URL. Its MCP App should show the brand-asset site in an `<iframe>`, but Claude blocks the site.

The capital `B` in the path is enough to cause this. For embedded sites (websites loaded inside an MCP App's view), a connector added by URL needs a lower-case path without `%`, `;`, or `//`. If the path contains a capital letter or one of those characters, the connector doesn't count as custom, and Claude blocks its origins.

Sofia can serve the connector at `https://tools.example.com/brand/mcp` and add that address. The user must still allow the origin in a conversation. Embedded sites for custom connectors are also available only to a limited set of organizations, and not in every conversation.